**Base64 in `Mcp-Param-{Name}` is not encryption**

`Mcp-Param-{Name}` headers carry mirrored tool parameter values on the Model Context Protocol (MCP) Streamable HTTP transport, and values unsafe as plain ASCII appear in them Base64-encoded as `=?base64?{value}?=`. SEP-2243, the proposal created 2026-02-04 that defines this format, warns that the encoding provides no confidentiality. It is merely an encoding and not encryption. Server developers SHOULD take this into account, since values designated for headers are visible to intermediaries such as load balancers, proxies and logging systems.